IP Legal is the intellectual property plugin for Claude in Anthropic's Claude for the legal industry guide. It covers trademark clearance, FTO (freedom-to-operate) triage, cease-and-desist drafting and response, DMCA (Digital Millennium Copyright Act) takedowns, OSS (open-source software) compliance, IP clause review, invention intake screening, and portfolio tracking. Anthropic says the plugin puts "loud guardrails" on anything that needs a specialist.